**I'm new to the DataHub Cloud plugin for Claude. Am I right that datahub-setup is what I'd use to find out whether the connection works?**

That's right. The DataHub Cloud plugin, listed in the Claude marketplace, includes `datahub-setup`, and its job is to verify and troubleshoot the DataHub Cloud connection. It confirms three things: that the DataHub Cloud MCP server (the server through which the plugin reaches DataHub) is reachable, that authentication is working, and that Claude can access the catalog. According to the plugin's listing, `datahub-setup` is meant for use when a user wants to set up DataHub, which fits someone connecting for the first time.